Screenplay drafts at a small film studio come from a background worker whose HTTP client abandons any call after a fixed total time. The developer has added continuation of long responses, yet the worker still hangs up before a response arrives.

The setting to fix is the client's whole-request timeout. In Resumable Messages, a Claude API beta (header `resumption-2026-10-08`), a response can pause at the server timeout and return a resumption token for the next request. A client that limits the time of a whole request should set that limit to the server timeout or higher, so that it waits for the response. This applies equally when the studio sends tokens back by hand and when the SDK resumes automatically, for example through Python's `BetaAutoResumeMiddleware`. If the worker's requests can't run for 60 minutes, the developer can shorten the server timeout so that turns pause sooner.